The model-supplied `path` argument

A `path` field in a Claude API tool input is untrusted model output. Schema validation is not path validation: an `input_schema` like the one below establishes that `path` is a string and says nothing about where it points. A Python tool such as `write_file` must confine the value to a project root before writing to it.

```python
"input_schema": {
    "type": "object",
    "properties": {
        "path": {"type": "string"},
        "contents": {"type": "string"},
    },
    "required": ["path", "contents"],
},
```